**My conditional memory edit didn't take effect**

The memory's stored content hash no longer equals the one your code read, for example because an agent session wrote to the memory in between. Claude Managed Agents memory stores (beta) decline such an update in order to avoid overwriting the concurrent write. Fetch the memory again with `GET /v1/memory_stores/{memory_store_id}/memories/{memory_id}` and repeat the edit against that fresh state. The check that held the write back is the `content_sha256` precondition.